**BM25 step 4: finding the best matches**

BM25 (Best Match 25), a lexical search algorithm used in RAG (retrieval-augmented generation) systems, ends by finding the best matches. At this point each query term already has a weight, with rarer terms weighted higher. The algorithm returns the documents that contain more instances of those higher-weighted terms. Claude Academy's course "Building with the Claude API" presents this as the fourth and final step.